# Monthly Claude API credits on the Team plan

Three Claude plans come with monthly credits for the Claude API: Max, Ultra and Team. The Team plan, which is sold by the seat, handles these credits at the level of the whole team.

On Team, the credits for every seat are combined into a pool, a single monthly balance for the organization. The pool has a ceiling of $500. The API usage is never charged to the Claude plan.

The size of the pool depends on the seats. Each time credits are deposited, the amount is worked out from the seats that are on the plan at that point, so the pool tracks the seat count as the team changes. A change in seats shows up in the following deposit.

Consider a team of five, with three Standard seats and two Premium seats. Its pooled balance is $260 a month. If the team adds one more Premium seat, for three Standard and three Premium, the credits for the next cycle rise to $360.

| Standard seats | Premium seats | Monthly API credits |
|---|---|---|
| 3 | 2 | $260 |
| 3 | 3 | $360 (from the next cycle) |

Both amounts sit below the cap. A larger team can keep adding seats, but its pooled monthly balance does not go above $500.